# Claude Code architecture: model, tools and harness

Claude Code is an agentic assistant that runs in the terminal. Coding is where it excels, but its scope covers anything that can be done from the command line. Writing docs, running builds, searching files and researching topics are all tasks it can help with.

## The loop

The way Claude Code works on a task is called the agentic loop. It has three phases:

1. **Gather context**, for example by searching files to understand the code.
2. **Take action**, for example by editing files to make a change.
3. **Verify results**, for example by running tests to check the work.

These phases are not strictly separated stages. They blend together and repeat until the task is complete, and tools are in use during all of them.

## The two components

Two components power the loop: models, which reason, and tools, which act. Claude Code itself is the layer wrapped around the model. It supplies the tools and manages the context that the model sees. The term *agentic harness* refers to this surrounding layer.

## Why tools matter

A model with no tools can only answer in text. Tools are what make Claude Code agentic, because they let Claude read code, edit files, run commands, search the web and interact with external services. They also close the loop. Every tool use returns information, that information feeds back in, and Claude's next decision is informed by it. A test run therefore serves as verification of the last edit and as fresh context for whatever comes after it.